A third-grade teacher knows his class better than any tool does, and he wants a say in what a math check targets before the questions are written. Anthropic's `k12-check-for-understanding` skill gives him that in Step 3.

After selecting a learning component, one separable idea within the standard, Claude is told to stop and ask. The message has three parts: one plain sentence, in a teacher's words and not the component's own wording, saying what students are asked to do and naming any constraint the component carries; one line of rationale; and one direct question. Claude is not to proceed to Step 4, where the check is built, until the teacher answers. If he redirects to a different component, or to more than one, his choice becomes the scope anchor. Claude restates it with its rationale in one line and scopes every item to it.